`earnings-preview-single`, the S&P Global plugin's skill for one-company earnings previews, says never to infer a fiscal quarter from the calendar date of a report. Its reason is that many companies have non-standard fiscal years. The example it gives is Walmart, whose fiscal year ends Jan 31, so that a Feb 2026 report covers Q4 FY2026 and not Q4 2025 or Q1 2026.